**Q: Product counsel here. Launch review and ad copy review in Claude for Legal: what handles them?**

The `product-legal` plugin in Anthropic's Claude for Legal repository has an agent for each. Launch Reviewer reviews a product launch against your team's risk calibration. Marketing Claims Checker flags marketing copy that needs substantiation, reframing or cutting. Run them with these commands:

```
/product-legal:launch-review
/product-legal:marketing-claims-review
```

The first starts Launch Reviewer and the second starts Marketing Claims Checker. Anthropic states that every output from the Claude for Legal plugins is a draft for attorney review, so the launch review and the flagged copy support your analysis rather than replace it.